The director of a choir attaches the wrong edition of a score while a Claude agent is arranging parts, and wants it taken back out. The developer of the arranging app has both the upload's ID and a second ID from the attach step, and must pick one.

The second is correct. In Claude Managed Agents, a file attached to a session becomes a resource with an identifier of its own, prefixed `sesrsc_`, such as `sesrsc_01ABC...`. The Anthropic Go SDK exposes it as `resource.ID` on the value that `client.Beta.Sessions.Resources.Add` returns. Detaching passes that ID as the argument and puts the session ID in the params.

```go
resource, err := client.Beta.Sessions.Resources.Add(ctx, session.ID, anthropic.BetaSessionResourceAddParams{
    BetaManagedAgentsFileResourceParams: anthropic.BetaManagedAgentsFileResourceParams{FileID: file.ID},
})
if err != nil {
    panic(err)
}

if _, err := client.Beta.Sessions.Resources.Delete(ctx, resource.ID, anthropic.BetaSessionResourceDeleteParams{
    SessionID: session.ID,
}); err != nil {
    panic(err)
}
```